An open-source maintainer, Dmitri, shuts his workstation down each evening. He wants Claude to do an overnight review anyway, and he would also like a run to start when something happens on GitHub.

A local scheduled task in Claude Code Desktop can't meet either need, because it runs on his machine and fires only while the app is open and the computer is awake. Dmitri should create a cloud scheduled task instead, a feature formerly called routines. A cloud task runs even when his computer is off and can also start on an API call or a GitHub event.

The trade-offs are that a cloud task works from a fresh clone with no access to his local files, and its minimum schedule interval is 1 hour. The Desktop app's **Scheduled tasks** page lists both kinds, so his cloud and local tasks appear in one place.